Is a full desktop environment really necessary for your automation? If Claude's task never leaves webpages, the answer is no. Screenshot, mouse and keyboard control of a desktop comes from the computer use tool (`computer_toolset_20260801`), but Claude Platform has a closer match for web-only work, one whose member tools read and act directly on the page without requiring a desktop. That match is the browser use tool.